**Limiting where a grant-application helper goes and what it uploads**

A nonprofit wants an assistant that fills in foundation grant forms online and attaches budget documents from one folder. The developer needs a say over which addresses get opened and which files can be sent. The browser toolset, in beta in the Python and TypeScript SDKs, has three options for web work that the computer toolset lacks:

- `url_policy` (TypeScript: `urlPolicy`) is the developer's URL policy, which the SDK calls before each `navigate` to a URL. It sees no clicked links, redirects or page requests.
- `file_policy` (TypeScript: `filePolicy`) sets upload roots and download path exposure, so the budget folder is configured here.
- The state report is supplied as the `_browser_state` method in Python and as `browserState` in TypeScript.

```python
browser = MyBrowser(backend, url_policy=url_policy)
```

`MyBrowser` is the developer's driver class and `backend` is what it operates. Options can't be changed after construction.